Two filters, `updated_at[gte]` and `created_at[gte]`, drive polling in Anthropic's beta Safety Cases API (Compliance API), and each belongs to its own resource. For Safety Cases, omit `updated_at[gte]` on the first run, then store the largest `updated_at` you've read and send it on the next run. For Safety Notices, Anthropic's messages listed at `GET /v1/compliance/review/notices`, send `created_at[gte]` with `order=asc` and store the largest `created_at`. Notices never change, and they have no `updated_at` or `order_by`.